A beekeeping cooperative wants Claude to turn hive inspection notes into tidy reports. Its developer has not yet picked between the two routes on Google Cloud and asks which groundwork survives either decision.

Claude Models on Google Cloud (Anthropic managed) and Claude Models on Google Cloud (Google managed) share four things:

- **Credentials:** both accept Google Cloud credentials, Application Default Credentials among them.
- **Bill:** charges from either one appear on the Google Cloud bill.
- **SDK:** both use the Anthropic SDK for the project's language, each through its own client.
- **Model IDs:** Claude 4.6 and later models keep their Claude API IDs on both.

Two limits apply. Shared credentials do not mean shared access, since each offering is granted separately through its own IAM roles. Models earlier than Claude 4.6 also have differently written IDs on the two offerings.